Tomás, a financial analyst, wants every color in his quarterly review to follow the deck's palette, so he uses palette references everywhere, including the chart gridlines and the card shadows.

Most of that matches the pptx skill in Anthropic's anthropics/skills repository. In a pptxgenjs structured deck, colors come from `const C = pres.SchemeColor`, where `C.text1`/`C.text2` are `dk1`/`dk2` and `C.background1`/`C.background2` are `lt1`/`lt2`.

Gridlines and shadows are different. Some options take hex only: `valGridLine.color`, `catGridLine.color`, `shadow.color`, and, on a one-series bar chart, `invertedColors` or more than one `chartColors`. A scheme color placed in one of them is written as `<a:srgbClr val="bg2"/>` without complaint. Tomás should read those values as hex from `THEME`, the object holding the deck's fonts and colors. Because they are fixed hex, they will not follow a later change of theme.